**Q: My laptop is shut overnight. Doesn't that rule out scheduling anything in Claude Code, since it runs on my machine?**

No. Claude Code cloud scheduled tasks run in the cloud rather than on your computer, and by default that cloud environment is managed by Anthropic. They are the option meant for work that should go ahead even when your computer is off, such as checking for CI failures overnight.

A clock isn't the only trigger, either. Besides running on a schedule, a cloud scheduled task can be started by an API call or by a GitHub event. You set them up at claude.ai/code/routines.